Nobody adding your connector in Claude should be redirected around and around with no way out. The safeguard in sign-up with Claude (beta) is a limit that applies per saved request: your authorization server saves each authorization request from Claude, and for each one it follows the instruction to bypass the login form only once. That instruction is the parameter `idp_hint=claude`, which Claude includes when the person chooses **Continue with Claude**.